A second Claude Code cloud session in the same environment can start fast even though the setup script installs large toolchains or pulls container images. It finds those files already on disk because Anthropic saved a snapshot after the script's first run, provided setup finished within roughly five minutes; slower setups get no snapshot. This behavior is called environment caching, and it works without you turning anything on or maintaining snapshots yourself.